Novelists use a manuscript continuity checker in which `claude-opus-5-6` reads chapter after chapter through a tool. Long books trigger server-side compaction, which summarizes the conversation so far. The developer expected each summary to refill the token allowance and sized it small for that reason.

Task budgets (beta, header `task-budgets-2026-03-13`) don't reset that way. A budget covers one agentic turn, meaning everything Claude does for one user message without tool results. When server-side compaction happens during a turn, the tokens that turn consumed beforehand still count, so `total` must cover the whole check. Tokens from before the turn do not count, even when a compaction at the start of a turn summarizes them. Today that exclusion applies only to the budget carried across a server-side compaction: the history of earlier turns still counts for as long as it remains in the context.